**Q: I put a variable in the `env` block of my settings.json to silence Claude Code's prompt about mounted drives, and I still get prompted for `/Volumes/USB`. Settings variables always work, don't they?**

Not this one. `CLAUDE_CODE_DISABLE_MOUNTED_DRIVE_RM_PROMPT` set to `1` turns off the mounted drive prompt for paths such as `/Volumes/USB`, but Claude Code ignores it when it comes from a settings `env` block. It has to be present in the environment that launches Claude Code, for example your shell:

```bash
export CLAUDE_CODE_DISABLE_MOUNTED_DRIVE_RM_PROMPT=1
claude
```

Also confirm that you are on Claude Code v2.1.304 or later, the minimum version for this variable.